**`start_coordinate` and `coordinate` on `left_click_drag`**

`left_click_drag` takes two points: it presses at `start_coordinate`, drags to `coordinate` and releases there. An optional `text` input names modifier keys.

```json
{
  "type": "tool_use",
  "id": "toolu_01Ed6j9VnA3yPw5rB8cQ2gSe",
  "name": "left_click_drag",
  "toolset_name": "computer",
  "input": {
    "start_coordinate": [200, 300],
    "coordinate": [600, 300]
  }
}
```

It is one of two drag methods in `computer_toolset_20260801`, the Claude API computer use toolset. The other pairs `left_mouse_down` with `left_mouse_up` and exists for drags that `left_click_drag` can't express.